**Q: MCP tools must have different permission options from custom tools in the `anthropic_beta_agent` data source, each with its own settings inside. True?**

Not true on either count. In Anthropic's Terraform provider (`anthropics/anthropic`), where `anthropic_beta_agent` reads a Claude Managed Agents agent, these three attributes share one shape:

- `tools.custom.permission_policy`
- `tools.mcp_toolset.configs.permission_policy`
- `tools.mcp_toolset.default_config.permission_policy`

Each offers the same three read-only nested attributes: `always_allow`, `always_ask` and `auto`. The nested schemas for those three list no fields of their own, so there are no further settings documented inside them. One detail is stated for custom tools specifically: their `permission_policy` can be absent when none was set, which means `always_allow`.